To tell the Claude API which external key config to delete, put the External Key's ID at the end of the request URL. The ID is a string whose length may not exceed 2048. In the beta organization endpoint Delete External Key, this value is the path parameter called `external_key_id`, and no other path parameter exists for that call.

```
DELETE /v1/organizations/external_keys/ekey_01AbCdEfGhIjKlMnOpQrStUv
```